# Runbook: Stopping a Claude Managed Agents Session That Was Started by Mistake

**When to use it:** a teammate launched a Managed Agents session with the wrong task, and you have only a terminal and cURL. A session is one run of an existing agent inside an environment.

**Preparation.** Every call in this runbook carries the same four headers, one of which is the Managed Agents beta header. Put them in an array once:

```bash
HEADERS=(
  -H "Content-Type: application/json"
  -H "x-api-key: $ANTHROPIC_API_KEY"
  -H "anthropic-version: 2026-10-21"
  -H "anthropic-beta: managed-agents-2026-04-01"
)
```

**1. See what exists.** Sessions and agents are separate resources, and each has its own list call. Both are plain GET requests.

```bash
curl https://api.anthropic.com/v1/sessions "${HEADERS[@]}"
curl https://api.anthropic.com/v1/agents "${HEADERS[@]}"
```

**2. Inspect the suspect session.** Set `SESSION_ID` and append it to the sessions path to retrieve that session's details.

```bash
curl https://api.anthropic.com/v1/sessions/$SESSION_ID "${HEADERS[@]}"
```

**3. Interrupt it.** An interrupt is an event that you post to the session's `events` endpoint, which is also where user messages go. The event object holds `type` and nothing more.

```bash
curl -X POST https://api.anthropic.com/v1/sessions/$SESSION_ID/events \
  "${HEADERS[@]}" \
  -d '{"events": [{"type": "user.interrupt"}]}'
```

**4. Delete it if it is no longer wanted.** Deletion targets the URL from step 2 and changes the method to DELETE. It sends no body.

```bash
curl -X DELETE https://api.anthropic.com/v1/sessions/$SESSION_ID \
  "${HEADERS[@]}"
```

Steps 3 and 4 are different operations: the first sends a `user.interrupt` event to a running session, and the second removes the session resource.